**A conversation about pointing a self-hosted Claude Managed Agents server at Amazon Bedrock**

Two engineers run self-hosted Claude Managed Agents, the option in which they host both the service and the sandboxes. Their server currently sends model calls to the Claude API.

**Priya:** We're consolidating inference on Amazon Bedrock. Can the server follow?

**Tomás:** Yes. Self-hosted Managed Agents can send model calls to Amazon Bedrock, Claude Models on Google Cloud (Google managed), Microsoft Foundry, or our own model gateway.

**Priya:** Which secret is affected?

**Tomás:** The inference credential, the one the server uses to authenticate its model calls. Today ours is a Claude API key. It can also be a cloud provider's credential, which suits this case, or the token a model gateway accepts.

**Priya:** Do the application teams need the new credential?

**Tomás:** No. The server holds it, and neither applications nor workers need it. Applications authenticate to our server with the server API key.

**Priya:** What will the new provider receive?

**Tomás:** On each model call, the conversation so far, with tool inputs and tool results included. That goes to whichever inference provider is configured. The Claude API is only the default destination.

**Priya:** I haven't touched the server's configuration before.

**Tomás:** Open the archive for the release we run and find `operator-guide.md`. Every release ships an operator guide for its own version. Give it to Claude to read, and Claude can help you configure and run the server and write code that connects to it.